**How `cited_text` is assembled**

`cited_text` equals the contents of `content[start_block_index:end_block_index]` joined together, where `content` is the array of text blocks in the cited `search_result` block. The field appears in `search_result_location` citations returned by the Claude Messages API. Take a search result with four text blocks and a citation with `start_block_index` 1 and `end_block_index` 3. Its `cited_text` is the full text of the second block followed by the full text of the third, concatenated into a single string. A one-block range yields that block's complete text.